A developer-experience lead is tidying up Claude Code on her team's machines. She wants to say which level of configuration a plugin marketplace is removed from, and she wants her usage metrics to show how each session was started.

Claude Code 2.1.152 added something for each job. The `claude plugin marketplace remove` command began accepting `--scope`, with the values `user`, `project` or `local`. This was done for symmetry with `marketplace add`, `install` and `uninstall`. To target the project level, she adds `--scope project` to the remove command.

For the metrics, the release added the session entrypoint as an OpenTelemetry metric attribute named `app.entrypoint`. The attribute is opt-in, so she has to turn it on with an environment variable:

```bash
export OTEL_METRICS_INCLUDE_ENTRYPOINT=true
```